**Borrowing a colleague's header for a giant audit write-up**

A verified security firm generates source code audit reports with Claude Mythos 5, and the biggest one needs about 200K tokens. A developer on another team gets outputs that long from Claude Opus 5.5 and passes along the beta header she uses:

```
output-300k-2026-03-24
```

It isn't listed for this model. Claude Mythos 5 tops out at 128K output tokens on the synchronous Messages API. The beta header allows up to 300k output tokens on the Message Batches API for Claude Opus 5.5, Opus 5, Sonnet 5.5, Sonnet 5, Haiku 5.5, Opus 4.8, Opus 4.7, Opus 4.6 and Sonnet 4.6, and Claude Mythos 5 is absent from that list.

The firm can split the report across several Claude Mythos 5 requests, or move that job to a listed model in a batch with the header.